**Why a mod ordering entry may do nothing in Claude Code**

Two situations leave a mod, a code-running plugin, outside the position someone requested for it. First, the ordering may have been written in a repository's settings file, where Claude Code disregards it completely; managed settings are where an organization puts it. Second, it may be in managed settings but name a plugin that doesn't qualify as the organization's own mod, in which case that id is passed over. Both rules govern the same pair of keys, `prependPlugins` and `appendPlugins`.